# Code review: a Python agent loop ported to the Claude computer toolset

A pull request switches a Claude API computer use integration from the beta `computer_20251124` tool to `computer_toolset_20260801`, a toolset whose individual tools (`left_click`, `key`, `zoom` and others) are called members. The request was updated, but the loop was not. Here `tool_use_blocks` is a list of dictionaries, and `handlers` and `make_result` are the application's own code.

```python
block = tool_use_blocks[0]
action = block["input"]["action"]
output = handlers[action](block["input"])
results = [make_result(block, output)]
```

**Comment 1: `[0]` discards work.** A response can hold several `tool_use` blocks. Iterate over all of them, one after another in order. When one fails, stop executing and answer each remaining block with `Not executed: an earlier computer action in this turn failed.`

**Comment 2: `action` is gone.** Member inputs have no `action` field. The action name is now the block's `name`, and the block carries `toolset_name`:

```json
{
  "type": "tool_use",
  "id": "toolu_01A9r5kQm2LxWc7vT3nZ4bJs",
  "name": "left_click",
  "toolset_name": "computer",
  "input": { "coordinate": [500, 300] }
}
```

Dispatch on both values. The other input fields, such as `coordinate`, are unchanged.

```python
if block.get("toolset_name") == "computer":
    handler = handlers[block["name"]]
```

**Comment 3: check `make_result`.** Each `tool_result` that answers a member call needs `"toolset_name": "computer"`. Its content is restricted to `text` and `image`.

**Comment 4: the `key` handler needs `repeat`.** The `key` member takes an optional `repeat` count between 1 and 100. The existing handler skips fields that it doesn't recognize, so a call with `repeat` set to 10 would produce one key press. Read the field and press the key that many times.